**Deprecation in MCP is a one-way street, right? And if it somehow got reversed, would the old countdown resume?**

Neither is right. A Deprecated feature of the Model Context Protocol (MCP) specification may be restored to Active. That takes a Specification Enhancement Proposal (SEP) that supersedes the deprecation SEP and documents the changed circumstances, and it follows the same approval path as the deprecation did.

The earlier countdown does not carry over. If the restored feature is deprecated again later, its minimum deprecation window, which is the number of months it must remain Deprecated, is measured afresh from the revision in which the new deprecation takes effect. Months spent Deprecated the first time do not count toward the new window.